Noor, a freelance consultant, has just received an API key from a client. Before writing any application code, she wants one terminal command that shows which skills come back from the Claude API.

A curl call to the List Skills endpoint does it. With the key stored in the `ANTHROPIC_API_KEY` environment variable, she runs:

```bash
curl https://api.anthropic.com/v1/skills \
    -H 'anthropic-version: 2026-10-21' \
    -H "Authorization: Bearer $ANTHROPIC_API_KEY"
```

The host is `api.anthropic.com` and the path is `/v1/skills`. The method is `GET`, which curl uses here without any flag. The `anthropic-version` header carries `2026-10-21`, and the key travels as a bearer token in the `Authorization` header. That header is in double quotes so that the shell expands the variable. A successful call returns status 200 with the skills in `data`, 20 per page by default.